The 1M-token context window of Claude Opus 4.6 translates to about 750k words. That estimate depends on the tokenizer, the component that splits text into tokens. Claude Opus 4.6 came before Claude Opus 4.7, the model that introduced the current tokenizer, so the older ratio applies to it. Under the current tokenizer, the same 1M tokens covers roughly 555k words, or 2.5M Unicode characters.